When a person's Claude Code plugin is blocked by a managed-mods-only policy, most of the plugin can still load. Its `provides.modules` is emptied and it moves on past the user tier, so the remaining parts take effect unless a mod the organization prepends or appends refuses or narrows it. What goes missing is every hook, tool and command of the hooks module, although that module's top-level code executes a single time in a closed context where calls on `$` go unserved. The option responsible is `allowManagedModsOnly` in the `sec-default` plugin.